**Aren't traceability and auditing just two words for the same thing?**

Anthropic's guide "Zero Trust for AI agents" treats them as different. Auditing captures events on the systems and services that agents interact with. Traceability looks at the agent actions themselves, such as internal actions, tool calls and sub-agent spawns. Where logs record individual actions, traceability joins those actions into complete sequences, so that each agent decision links back to the original event that triggered it. That chain is what enables root cause analysis and accountability during an incident investigation.